Copying a token from her terminal into a build pipeline's secrets worked once for a developer on a vending-machine restocking planner. The next run failed, because the token she had pasted was short-lived. It came from the `ant` CLI admin sign-in, which is meant for a person at a terminal.

Her pipeline's platform has an identity provider, so Workload Identity Federation (WIF) is the route Claude Platform offers for this job. An admin of the Claude Console organization creates a federation rule that grants the `org:admin` scope, the scope for managing the whole organization. The job then gets its `org:admin` token through WIF. A token with only that scope can't call Claude.

Had the platform lacked an identity provider, a Console Admin API key, a stored secret that belongs to the organization, would fit the job instead.